Diego maintains a tutoring app that sends the same long biology chapter to Claude on Amazon Bedrock dozens of times within a few minutes. He had heard that Claude can reuse work on repeated text and assumed it would notice the repetition by itself. His costs stayed flat.

The feature he heard about is prompt caching, and on Amazon Bedrock it is not enabled automatically. The developer controls what gets cached by manually adding a cache point, a small part that tells Claude to cache the work done for everything before it. In Python it looks like this:

```python
content = [
  {"text": chapter_text},
  {"cachePoint": {"type": "default"}}
]
```

Until Diego adds that part, nothing is written to the cache, however often the chapter repeats. Once it is there, follow-up requests can reuse the work, as long as the chapter is unchanged, is at least 1024 tokens long, and is resent within 5 minutes.